**Q: We're moving our agents built on the Claude Agent SDK into production, and I have no idea what they're doing out there. Can I send their activity to the monitoring stack we already run?**

Yes, as long as that stack accepts the OpenTelemetry Protocol (OTLP). The Claude Agent SDK can export three kinds of OpenTelemetry data: traces (in beta), metrics, and log events. The destination can be a hosted observability platform or a collector that you host yourself, since the requirement is OTLP support.

The exported data answers the usual production questions: which tools an agent called, how long each model request took, how many tokens it spent, and where failures occurred.